A city parks department must send all model traffic through a shared municipal service that refuses streamed responses and also refuses web tools. Its trail-condition agents are about to move off release 0.16.0.

Self-hosted Claude Managed Agents has a fix for each refusal when the upgrade starts from 0.16.0 or earlier and the service is an `anthropic-messages` model gateway. If the gateway rejects streaming, set `inference.gateway.streaming` to `false`. If it rejects web tools, delete every `web_tools` setting. Both edits go in the new release's files.

The second fix has consequences to check beforehand. With `web_tools` deleted, the server refuses any agent that names a web tool and leaves that tool on. Other agents lose the tools with no error, so nothing signals that they can no longer use them. The department should review its agents for both cases.